**We're evaluating Claude Code for our engineering org. What numbers did Ramp actually see?**

Anthropic reported three figures for Ramp in its October 28, 2025 article "Fix software bugs faster with Claude." On volume, Ramp had more than 1 million lines of AI-suggested code within 30 days. On incident handling, triage time fell by 80%. On adoption, weekly active usage stood at 50% across Ramp's engineering teams. The article gives these results for a company that uses Claude Code across hundreds of services, and the 80% figure refers specifically to incident triage time.